Months after a manufacturer won a judgment and its counsel marked the case finished, the other side files an appeal. The associate counsel handling it asks whether he can switch the old record back to active. The matter-close skill in the litigation-legal plugin of Anthropic's claude-for-legal repository lists re-opening among the things it does not do.

When a closed matter comes back, whether through an appeal or through related litigation, the skill's instruction is to open a new matter that references the closed one in `matter.md`, the per-matter file that holds intake context. New matters enter the plugin's log through `/litigation-legal:matter-intake`. The original matter stays closed and remains in `_log.yaml` and on disk, so the reference points to a record that still exists.